A sales coordinator finds a plugin that comes with its own connector to a service she uses daily. Her company didn't supply the plugin. She wonders whether she will have to log in separately for each chat, each task and her Monday scheduled report.

Her company runs a third-party (3P) deployment, where Claude Desktop v4.23118.0 (2026-11-05) added sign-in for a plugin's own connector in Cowork and Chat. One sign-in serves all her tasks, chats and scheduled tasks, so she signs in once.

She will also meet a prompt on the way. The same release added a confirmation before a person adds, uploads or turns on a plugin that the organization didn't provide, and her plugin falls in that group.